**Preview routing**, on the **Identity and access** page of the Claude for Government tenant portal, gained a warning in release 2026.12.11.1. The warning appeared when an address had no active synced user for the provisioning rules to match against.